A senior attorney has a worry about any AI-drafted policy: a rule might sound authoritative and have no basis at all. How would she tell which sentences rest on published guidance? The policy-starter skill in the ai-governance-legal plugin, part of Anthropic's claude-for-legal repository, addresses this in its list of don'ts, which begins "Don't invent policy language." Every substantive rule in the draft has to meet one of two conditions. It must be traceable to a cited source, or it must carry this flag:

`[review — adapted, no direct source]`

A rule adapted from a specific source shows its attribution inline, for example `[ABA Formal Op. 512]`. A rule carrying the flag is one she should examine herself, since no direct source stands behind it.